Windsor.ai for CRM, a plugin in the Claude marketplace, can write to HubSpot as well as report on it. The listing gives different operations for different record types. Contacts can be created, updated and upserted, where an upsert updates a record that exists and creates one that does not. Companies, tasks and notes can be created. Deals can be created and updated. These changes are made from Claude through Windsor.ai.